**If we go with Locked down for Claude Desktop on 3P, who handles updates and logs? I figured Anthropic would still push fixes.**

Your team handles both. With the Locked down security profile for Claude Desktop on third-party (3P), Anthropic receives no telemetry or logs from the app and does not deliver updates. The profile sets `disableEssentialTelemetry`, `disableNonessentialTelemetry` and `disableAutoUpdates` to `true`, and points `otlpEndpoint` at your own collector. Log collection and update distribution therefore belong to your organization. The Standard profile works differently: it leaves telemetry and auto-updates on so that Anthropic can diagnose issues and ship fixes.